Checking `organization_id` tells a handler how to treat a personal settings change from the Compliance API Activity Feed. If the field has a value, the entry is that organization's, and the rules for activities that belong to a member's account do not apply. The type in question is `claude_user_settings_updated`. Among sign-ins, email link and social logins count as account-level, while sign-ins through SSO, the `sso_login_*` types, are not listed that way.